A bakery franchise's developer is preparing a setup checklist for a recipe-scaling service and hasn't yet chosen between two clouds. One checklist item reads "be able to trace requests that touch our uploaded instruction folders."

Those folders are Agent Skills, and auditing Skills API requests on either platform means turning on the cloud provider's logs:

* **Claude Platform on AWS:** enable AWS CloudTrail data events.
* **Claude Models on Google Cloud (Anthropic managed):** enable Data Access logs in Cloud Audit Logs.

The Google Cloud option needs a second checklist entry. Data Access logs can miss actions taken in the Claude Console, so a Skill that a colleague deletes there may leave no entry. To capture those actions, turn on the Compliance API and use its Activity Feed. The feed records nothing from periods when the Compliance API is off, so it should be enabled before launch.